**Always up to date, yet on the same revision**

Every Monday, the developer behind a hardware store's product Q&A widget installs the newest small update of his Claude library. He assumed this habit would eventually carry him onto the latest dated revision of the API, and he is surprised to hear from a colleague that it will not.

All requests to the Claude API use an API version. In the Anthropic TypeScript SDK (`@anthropic-ai/sdk`), that version is the one that was current when the SDK's major version was released, so updates inside one major version leave it unchanged. To move the widget to a newer API version, he upgrades `@anthropic-ai/sdk` to a new major version. Reaching `2026-10-21`, for example, means upgrading to SDK 1.0.0, the first release that uses it.